**So at the end of a review in Anthropic's prior-auth skill, the summary shows different things depending on whether it was approved, denied or pended?**

That's right. The final summary of the Decision & Notification subskill, part of the Prior Authorization Review Skill in the anthropics/healthcare repository, varies by outcome. For an approval, Claude is told to show the authorization number, the valid dates, the approved services, any limitations and a brief rationale. A denial calls for specific denial reasons with policy references, along with information on appeal rights. When the decision is pending, the summary gives the response deadline and the list of required documentation. In all three cases it also includes request details: the request ID, the member's name and date of birth, and the service description.